In Anthropic's claude-for-legal repository, the ai-governance-legal cold-start-interview skill pairs a question with a research task for both state law and sector rules. For US state AI laws, Claude is told to ask which states the company operates in and then research each state's AI, biometrics and automated-decision laws that are in effect or pending. For sector regulation, Claude asks about the company's sector and researches the sector-specific AI guidance from the relevant regulators. The sectors the skill names are financial services, healthcare, employment, education and critical infrastructure.